Most of Tomás's meeting lookups for a sales team's reporting script succeed, but a few come back as "Meeting not found." Comparing them, he sees that every failing identifier begins with a slash.

Those identifiers are Zoom meeting UUIDs, and the partner-built Zoom plugin for Claude covers the case in its REST API common-errors reference. A UUID that starts with `/` or contains `//` must be double-encoded before it goes into the URL. Wrong UUID encoding is one of the causes the reference gives for a 404 with code 300. The fix applies `encodeURIComponent` twice and places the result at the end of the meetings path:

```javascript
// UUID starts with / or contains // → double-encode
const uuid = '/xyzAbC123==';
const encoded = encodeURIComponent(encodeURIComponent(uuid));
fetch(`https://api.zoom.us/v2/meetings/${encoded}`, { headers });
```

Tomás applies the same step to UUIDs containing `//`.